**Remove folder in Claude Desktop**

**Remove folder** takes an added folder out of a Code tab session on Claude Desktop v18.57950.1 or later. Open the session details panel, right-click the folder's name in the **Environment** card, and select **Remove folder**. Removal doesn't guarantee that the folder is out of reach. Claude can still get to a folder you removed, or never added, for example through a parent folder in the session, the `permissions.additionalDirectories` setting, or Auto or Bypass permissions mode.